The two-level CLAUDE.md split is a common layout for Claude Code in large codebases. The root `CLAUDE.md` holds instructions that apply everywhere, such as coding standards and commit conventions:

```markdown
Run package scripts from the package directory, not the monorepo root.
Prefix commit subjects with the package name, for example `api: add rate limiting`.
```

The second level holds conventions for each area's stack: one `CLAUDE.md` per package in a monorepo, or one per subsystem such as `src/db/` or `src/api/` in a large single tree. Commit the files so teammates inherit them. Each directory's owner typically maintains its file.